The variance-commentary skill, part of the month-end-closer plugin in Anthropic's anthropics/financial-services repository, tells Claude to use the materiality threshold that the firm provides. That threshold is the level at or above which a line's absolute variance gets flagged for commentary. The skill also sets a default: 5% of the line or a fixed floor, whichever is greater.